Allowing every inference geo on an Anthropic Workspace is expressed in the API as "unrestricted", but Terraform spells it `["unrestricted"]`, a one-element list. A list of specific geos narrows what is permitted. All geos are allowed by default when nothing is specified, and deleting the setting from a configuration later leaves the workspace's existing value in place. The argument in question is `data_residency.allowed_inference_geos` on the `anthropic_beta_workspace` resource of the Anthropic Terraform provider.